**Q: I assumed every Claude model emits todo tool calls in the Agent SDK. My Python tracker sees none. What options am I missing?**

Not every model gets them. In Claude Code v2.1.268 and later, the task-tracking tools are on by default only for Claude Opus 4.7, Claude Sonnet 4.6, Claude Haiku 4.5 and earlier models. Any other model, including an unrecognized model ID, needs an opt-in. These options for `query()` include one:

```python
options = ClaudeAgentOptions(
    max_turns=20,
    permission_mode="acceptEdits",
    env={"CLAUDE_CODE_ENABLE_TODO_TOOLS": "1"},
)
```

`CLAUDE_CODE_ENABLE_TODO_TOOLS` opts the session in, so `TaskCreate` and `TaskUpdate` calls can appear in the stream. In Python, `env` is merged on top of the inherited environment. If `cli_path` points at your own Claude Code install, that install's defaults apply instead of the bundled binary's.